AI Governance Legal is a Claude plugin that triages AI use cases against the user's governance tiers, runs impact assessments, and reviews vendor AI terms. It checks whether an organization's AI policy has kept pace with its practice. The plugin ships with a policy-starter skill (a skill is a reusable, encoded workflow for Claude) that drafts a firm AI policy from published model policies. Anthropic lists it in its Claude for the legal industry guide.